# Troubleshooting Questions for the riv2025 Coding Agent Demo

These answers cover the common issues that the CLAUDE.md of Anthropic's archived `riv2025-long-horizon-coding-agent-demo` records. The repository dates from AWS re:Invent 2025 and is no longer maintained.

**Why do the GitHub workflows fail without an error?**
Missing labels cause silent failures. The labels `agent-building`, `agent-complete` and `tests-failed` must all exist. The first is created like this:

```bash
gh api repos/OWNER/REPO/labels -f name="agent-building" -f color="FBCA04"
```

The same command form creates `agent-complete` with color `0E8A16` and `tests-failed` with color `D93F0B`.

**Why can't deploy-preview find the built app?**
That workflow searches workspace subdirectories for `dist/`. An app with a different build output directory needs an updated find pattern in `.github/workflows/deploy-preview.yml`.

**What helps when the agent seems stuck or the session is stale?**
Read the SSM parameter (a value stored in AWS Systems Manager) `/claude-code/session-id` to learn the current session. Stop it with `make stop-session SESSION_ID=xxx`, or clear everything with `make reset`.

**Why does CloudFront serve old content?**
Its cache needs invalidating. `make reset` includes that step, and it can also be done by hand:

```bash
aws cloudfront create-invalidation --distribution-id DIST_ID --paths "/*"
```

**What should be checked after editing `bedrock_entrypoint.py`?**
Look at any JSON written inside Python f-strings. Its braces must be double-escaped as `{{` and `}}`, and CLAUDE.md notes that this has been a source of bugs in the SSM parameter instructions.